`meeting:read:local_archiving_token:admin` is the only granular OAuth scope listed for getting a Zoom meeting's archive token for local archiving. Although it belongs to the archiving endpoints, it begins with `meeting` rather than `archiving`. The granular scopes reference in the partner-built Zoom plugin of Anthropic's knowledge-work-plugins repository lists two other Zoom Meeting archiving endpoints with an admin scope alone: `archiving:read:archived_file_statistics:admin` for getting archived file statistics, and `archiving:delete:archived_files:admin` for deleting a meeting's archived files.